**The measured-alone ratio**

A measured-alone ratio is the contribution figure for a kept latency change when every change to a Claude API workload was tested separately. It is the change's own measured ratio from its solo comparison against the current setup, and it is listed under the result that includes the change. The figure carries a label saying it was measured alone. That label matters because latency effects don't simply add, so solo ratios don't describe how the changes behave in combination.